**Q: I'm trying to picture how Claude gets around a site and reads it in the browser-use-demo without leaning on screenshots. What does it have for that?**

Four web-specific actions in the browser-use-demo from Anthropic's claude-quickstarts repository cover moving around and reading. The `navigate` action requires text, which is either a URL or "back" or "forward" to move through browser history. The `read_page` action returns the DOM tree with element refs, the identifiers used to target elements, and passing `text="interactive"` filters the result. With `get_page_text`, the tool extracts all text content from the page. Finally, `find` requires text, searches the page for it and highlights the matches. None of these four actions is available in computer use.